**FAQ: "The session already exists. Can I still change it?" (Claude Managed Agents)**

A session is a stateful interaction with a pre-created agent. These answers apply after it has been created.

**Which parts of the agent configuration stay editable?**
Two fields do: `tools` and `mcp_servers`. Both are changed with `sessions.update()`, and the session has to be `idle`. The arrays that you send replace the existing ones in full.

**What about the session's name or spending cap?**
`title`, `metadata` and `budget` are not agent-configuration fields. They have session-update paths of their own.

**The agent keeps searching a site that I want excluded. Do I need a new session?**
No. The per-tool web settings, such as `allowed_domains` and `blocked_domains`, can be changed with `sessions.update()` while the session is `idle`, and the new lists govern the remainder of that session. Keep the toolset's `default_config` and `configs` and every custom tool's `permission_policy` in the replacement array. Without them the policy reverts to `always_allow` and the web tools are enabled again.

**I left an instruction out of the system prompt. Can I add it?**
The configured `system` field cannot be edited for the session's lifetime. System-level context can still be appended by sending a `system.message` event between turns.

**The SDK shows `vault_ids` on the update call. Can I attach a vault with it?**
The parameter exists in the SDK, but the API rejects it with "Not yet supported". Vault IDs, the session's references to MCP credentials, can be supplied only when the session is created.